**Blameless review: a plan that refused to start**

*What we run.* Our root configuration for Anthropic's Terraform provider acts as two identities on the Claude API, in two organizations. Every identity beyond the first needs its own aliased provider block, and a module receives such a block through `providers`:

```hcl
provider "anthropic" {
  organization_id = var.organization_id
}

provider "anthropic" {
  alias           = "research"
  organization_id = var.research_organization_id
  profile         = "research"
}

module "research" {
  source    = "./modules/research"
  providers = { anthropic = anthropic.research }
}
```

*What happened.* An engineer ran `ant auth login --profile research` and then `terraform plan`. The provider exited with an error before it planned anything.

*Why.* The aliased block uses the research profile and nothing else, so it was fine. The unaliased block sets no `profile` and takes whatever the environment offers, such as a federation profile named in `ANTHROPIC_PROFILE` or the active `ant auth login` profile. Logging in made `research` the active profile. That profile belongs to the other organization, so the provider halted, as it does before any plan or apply in this situation.

*Why a colleague couldn't reproduce it.* The default block picks up the new login only when no environment variable comes earlier in the credential lookup order. Her shell had such a variable set.

*Fix.* The engineer ran `ant profile activate default` to switch back. On a machine with no profile named `default`, the command is `ant auth login --profile default`.

*Follow-up.* New team members now read the `managed-agents/multiple-identities` example in the provider's repository, which shows the whole pattern and uses one module twice.